**The Claude Academy course "Claude with Google Cloud's Vertex AI"**

Claude Academy, found at academy.claude.com, hosts a course titled "Claude with Google Cloud's Vertex AI". Its subject is reaching Claude through Vertex AI and building with it there, and one of its first lessons is devoted to Vertex AI setup.

The material is divided into eight topic modules, listed in this order:

1. Accessing Claude with the API
2. Prompt evaluation
3. Prompt engineering techniques
4. Tool use with Claude
5. Retrieval Augmented Generation
6. Features of Claude
7. Model Context Protocol
8. Agents and workflows

Each of the eight modules closes with its own quiz. A final assessment quiz comes after the last module, which brings the total to nine quizzes. The course also offers a completion badge.

The eighth module, "Agents and workflows", is the last topic before the final assessment. Three of its lessons each treat one workflow type: parallelization workflows, chaining workflows and routing workflows. It then turns to agents, with a lesson on agents and tools and another on environment inspection, and its last lesson before the quiz sets workflows against agents.

A learner who follows the listed order therefore begins with API access and Vertex AI setup, passes through evaluation, prompting, tools, retrieval, Claude's features and the Model Context Protocol, and arrives at agents at the end.